**How can a vault remember which application user it belongs to?**

An application that has its own user IDs can write one onto a Claude Managed Agents vault (beta), so the stored MCP credentials are tied to that user. Metadata on the vault carries the link. In the Anthropic Java SDK the value `"usr_abc123"` is first wrapped by `JsonValue.from(...)` from `com.anthropic.core.JsonValue`, then stored under a key like `external_user_id`. The method doing the storing is `putAdditionalProperty` on `VaultCreateParams.Metadata.builder()`.

```java
VaultCreateParams.builder()
    .displayName("Alice")
    .metadata(VaultCreateParams.Metadata.builder()
        .putAdditionalProperty("external_user_id", JsonValue.from("usr_abc123"))
        .build())
    .build();
```